A converted file comes back to Yuki, an assay developer, with a warning about a unit the checker does not recognize. She needs to know whether the file was rejected.

It was not. The validator in the instrument-data-to-allotrope skill (bio-research plugin, Anthropic's anthropics/knowledge-work-plugins repository) uses soft validation. Unknown techniques, units or sample roles generate warnings, not errors. The reason is forward compatibility. The rules are based on the Allotrope ASM (Allotrope Simple Model) specification of December 2024, from https://gitlab.com/allotrope-public/asm, and were last updated on 2026-01-07. If Allotrope adds new values after December 2024, the validator does not block them and instead flags them for manual verification.

Yuki's next step is to verify the unit by hand. If she needs such warnings treated as errors, she uses strict mode:

```bash
python scripts/validate_asm.py output.json --strict
```